**On-call handoff note: checking on a long-running Managed Agents session**

Aiko, the migration agent is still working in its Claude Managed Agents session, and you will want to look in on it during your shift.

Confirm first that your `ant` CLI is version 1.32.0 or later, because the command below requires it. Next you need the session's ID, which must belong to a session in your workspace. I copied mine from the response that came back when the session was created. You can also find it in the Claude Console, or list the sessions yourself:

```bash
ant beta:sessions list
```

With the ID in hand, attach your terminal:

```bash
ant beta:sessions connect sesn_011CZkZAtmR3yMPDzynEDxu7 --verbose
```

This connects to the session that already exists. The transcript so far loads, and new activity appears as the agent produces it. You will see messages and tool calls, and each call shows how long it took and what its outcome was. The status bar tells you whether the session is running, idle, or waiting for your approval.

I added `--verbose` (short form `-v`) because it opens the view with detail showing: tool inputs and results, token usage, and status events. If that is too much to read, Ctrl+O hides it, and pressing Ctrl+O again brings it back.

You don't have to stay attached. Ctrl+C detaches you, and so does Ctrl+D when the input line is empty. Either way the session carries on without you, and the next time you connect you get its full history. That also means Ctrl+C won't help if the agent starts doing something wrong. Press Esc while it is running to interrupt it.